**Half our teams are on Google Cloud and half on Azure. Can each group use Claude and have it land on the bill they already get?**

Both clouds have an option that lets you keep your existing account and billing.

On the Google side, the offering is Claude Models on Google Cloud. It is operated by Anthropic or Google, and charges are billed through Google Cloud.

For the Azure teams, the route is Microsoft Foundry. It serves Claude on Azure-native endpoints, and billing runs through the Azure Marketplace.

So your Google Cloud group would use Claude Models on Google Cloud and pay through Google Cloud, while your Azure group would use Microsoft Foundry and pay through the Azure Marketplace.